**Native Application** in Okta and the **Mobile and desktop applications** platform in Entra ID are the public/native client registrations to use for LLM gateway single sign-on in Claude Desktop on third-party (3P). They suit the app because it is a public PKCE client that sends no client secret. An application's type generally can't be changed after creation, so one registered as a confidential (Web) client may have to be replaced with a new application.